Two programs at a regional bakery chain use Claude: one writes shelf labels and the other summarizes store managers' end-of-day notes. Each is registered as its own machine-to-machine app in Okta. Pressed for time, the developer considers loosening the label writer's existing sign-in rule until it covers both.

With Workload Identity Federation (WIF), where a federation rule determines which Okta tokens can be exchanged for an Anthropic access token, sharing one rule across service apps is discouraged. Create a separate rule for each app. The label writer keeps its rule, and the summarizer gets a second one whose `subject_prefix` holds its own full Client ID, without a trailing `*`, and whose `audience` is `https://api.anthropic.com`. Both apps share an issuer if they sit under the same Okta authorization server, and dropping `subject_prefix` would admit every service app on it. Rule values can be entered in the Claude Console wizard or sent to the Admin API.